**Limit by role** is the switch behind the whole **Who is inspected** section of the Inference hooks settings page. Inference hooks, a feature only for Claude Enterprise organizations, send prompts and tool calls to your AI security server for an allow or deny verdict. Turning **Limit by role** on starts the **Inspect** setting on **Everyone except excluded roles**, and you choose the roles to exclude beneath it. No role is on the exclusion list by default. While the list is empty, every governed request is inspected, unless **Inspect** is set to **Only selected roles**.